Two engineers at a travel startup disagree about how to build features on their MCP (Model Context Protocol) server. Jun wants one building block for everything, while Elke suspects the features differ.

One question helps: who needs to control each piece of functionality? Tools serve the model, so use them to extend Claude's capabilities. Resources serve the app, so use them to get data into the UI. Prompts serve the users, so use them to offer predefined workflows. By that test, a fare lookup that Claude calls when needed is a tool, a destination list shown in a picker is a resource, and a "plan my weekend" button is a prompt. These are high-level guidelines, so the pair should apply them to their specific use case.